# Code review: authorization in a Claude Desktop bootstrap handler (Node.js, Microsoft Entra ID)

A bootstrap server is the self-hosted HTTPS endpoint that returns each Claude Desktop user's configuration. This draft handler uses the `jose` library. `JWKS` is the tenant's published signing key set, `ALLOWED_EMAILS` is a set of addresses, and `PROFILES` holds configuration objects.

```js
let payload;
try {
  ({ payload } = await jwtVerify(token, JWKS));
} catch {
  return res.status(401).json({ error: "invalid_token" });
}
if (!ALLOWED_EMAILS.has(payload.email)) {
  return res.status(401).json({ error: "invalid_token" });
}
return res.json(PROFILES.default);
```

**Authentication is incomplete.** Verifying the signature against the JWKS is required, and so is checking `iss`, `aud` and `exp`. Name the expected issuer and audience, and keep `401` for any token that fails.

**The entitlement check uses the wrong claim.** Neither `email` nor `preferred_username` should be the sole basis for authorization: both can change, and guests or external identities may lack them. Entra ID provides `oid` (the directory object ID) as the stable user identifier, and `roles` (app roles) or `groups` for membership. With Okta the equivalents are `uid` or `sub`, and `groups` through a custom claim rule. Generic OIDC offers `sub` and a provider-specific group claim.

**The status code is wrong.** A valid token from someone without entitlement gets `403`.

```js
const ENTITLED_ROLES = new Set(["cowork-user", "cowork-power-user"]);

try {
  ({ payload } = await jwtVerify(token, JWKS, {
    issuer: `https://login.microsoftonline.com/${TENANT}/v2.0`,
    audience: CLIENT_ID,
    algorithms: ["RS256"],
  }));
} catch {
  return res.status(401).json({ error: "invalid_token" });
}
const roles = payload.roles ?? [];
if (!roles.some((r) => ENTITLED_ROLES.has(r))) {
  return res.status(403).json({ error: "forbidden" });
}
```

**Approved as written:** returning `PROFILES.default` to all entitled callers. Split profiles by user or group only when credentials, model allowlists or telemetry attribution must differ.